**Claude's shell commands already run in a container. Is anything left to lock down?**

*Experienced with containers, new to the Claude API bash tool.*

Isolation is one layer of several. Commands from the bash tool (`bash_20250124`) are untrusted model output that your code executes, and a container, VM or restricted user covers only the question of where they run. Add the rest:

- an allowlist of permitted executables
- rejection of the shell operators `&&`, `|`, `;`, `` ` `` and `$()`
- timeouts and resource limits
- a log of every command

Make the executable filter an allowlist, which names what may run. A blocklist, which names what may not, is not sufficient. When you refuse a command, return a `tool_result` with the reason and `"is_error": true`.